**Q: Every new backend hire installs four Claude Code plugins one at a time, and somebody always forgets one. Can we make it a single command?**

Yes, publish a bundle: a plugin whose manifest has a `name` and a `dependencies` array. A plugin manifest needs only `name`, so a plugin that just lists others is valid. A platform team might publish this in an internal marketplace:

```json
{
  "name": "backend-standard",
  "version": "1.0.0",
  "description": "Standard plugin set for backend engineers",
  "dependencies": [
    "secrets-vault",
    "deploy-kit",
    { "name": "db-migrate", "version": "^3.0" },
    "oncall-runbook"
  ]
}
```

That file is `.claude-plugin/plugin.json`. New hires then run one `claude plugin install` for the bundle instead of installing each plugin separately, and you can publish a different bundle for each role.